**Renaming a federation issuer from the shell**

To rename a trusted external OIDC identity provider in the Claude API from a terminal, send a JSON body with three headers: `Content-Type: application/json`, `anthropic-version: 2026-10-21` and `Authorization: Bearer` followed by a token.

```bash
curl https://api.anthropic.com/v1/organizations/federation_issuers/$FEDERATION_ISSUER_ID \
    -H 'Content-Type: application/json' \
    -H 'anthropic-version: 2026-10-21' \
    -H "Authorization: Bearer $TOKEN" \
    -d '{"name": "github-actions"}'
```

The bearer value has to be an `org:admin` OAuth access token rather than an Admin API key. This POST request reaches the Update Federation Issuer endpoint.